A small security team at a media company works out of one monitoring product all day. The team lead worries that overseeing Claude will mean another console to watch and a second set of alerts to build.

According to Anthropic's announcement dated May 21, 2026, an organization that already uses one of the supported security and compliance platforms enables coverage of its Claude usage by connecting and configuring its Claude instance. The data then flows into the same dashboards and alerting workflows that the organization uses for everything else. The data is supplied by the Claude Compliance API, which provides conversation content from Claude Enterprise and activity events from Claude Enterprise and the Claude Platform. The condition is that the team's product is a supported platform, which the lead can check in the partner list in Anthropic's Help Center.